**The Agent SDK path in Claude Commerce Agents**

The Agent SDK path runs the shopping and merchant agents of Anthropic's commerce-agents repository with the same prompt, skills and tools as the other paths, but the Claude Agent SDK runs the loop, and nothing runs after the turn. The shopping entry point accepts `--once` for a single prompt. The merchant entry point opens a console in which staged changes, the merchant writes awaiting a person's approval, are approved with y/N.

```bash
python shopping-agent/runtime-agent-sdk/main.py --once "a two-person tent under $250"
python merchant-agent/runtime-agent-sdk/main.py
```